Staff at a property management firm request access to the leasing team through an internal form, and an administrator then clicks through claude.ai settings for each approval. The form's approve button can do the work itself.

For a Claude Enterprise organization, the Admin API adds a person to a group with `POST /v1/organizations/rbac_groups/{rbac_group_id}/members`, identifying them by `user_id`. The Enterprise Admin API key needs the `write:rbac_groups` scope. The handler, written with the Python SDK:

```python
import anthropic

client = anthropic.Anthropic()

member = client.beta.organization.rbac_groups.members.add(
    "rbac_group_01UvWxYzAbCdEfGhIjKlMn", user_id="user_01AbCdEfGhIjKlMnOpQrSt"
)
print(member.user_id, member.email)
```

Success returns an `rbac_group_member` object with `rbac_group_id`, `user_id`, `email` and `created_at`. The requester must already belong to one of the enterprise's organizations, or the call returns 404. It returns 400 if they are already in the group, or if the group is a `scim` group managed in the identity provider.